**Retiring the pasted instructions**

Each month Hannah, finance director at a small theatre, pastes the same long note into Claude before requesting her board update: the order of topics, the tone, and a reminder to verify totals. Twice she has pasted an outdated copy.

A skill replaces that note. In Claude, a skill is a set of instructions for one kind of work, such as a Monday status deck or a monthly board update. Hannah saves her format and her checks once, and Claude follows them each time she asks for that work. The update itself arrives as an artifact, the doc or deck Claude builds in a panel beside the chat.

To create the skill, she describes her process in a conversation and Claude writes it. Her house style, including layout habits and words to avoid, can go in a skill as well.